A Hosted on Anthropic deployment is what `file_id` sources require when Claude's PDF support is used on Microsoft Foundry. A `file_id` source points a `document` content block at a file uploaded earlier with the Files API. PDF support itself is stable on Microsoft Foundry, and the deployment condition is stated specifically for this one kind of source.